A translation bureau's glossary manager passed Anthropic's review some time ago, but its Claude-account login is currently limited to the bureau's own members. Freelance translators outside the company now need accounts, and the developer wonders which setting lets them in.

The control is **Who can link**, found on the **Settings** tab of the OAuth app in the Claude Console. For an organization-only Sign in with Claude app (the service is in beta), the **Any Claude user** option is available once Anthropic has approved that app. It comes with one requirement: the homepage must be on a proven domain, meaning one whose control the organization has demonstrated through a DNS TXT record.

An app that Anthropic has not approved gets **Test users only** instead and must then be published. Opening an app to outsiders can stop members from signing in until Anthropic approves it.